**Connect to the IdP by hostname (Claude apps gateway)**

Connecting to the IdP by hostname is a Claude apps gateway option, available on v2.1.331 or later, in which the gateway passes your forward proxy the hostnames of the identity provider (IdP) instead of the IP addresses it resolved. It fits one case: the proxy refuses `CONNECT` to IP addresses, and the deployment also needs `NO_PROXY` entries. Those entries rule out proxy-only egress, the mode in which the gateway hands the proxy hostnames without resolving them. With this option on, the gateway stops checking what a proxied IdP hostname resolves to, so the proxy has to do that check.